Keeping the working-memory file CLAUDE.md fresh and relevant requires entries to move in and out as work changes. A completed project, a person who has stopped being a frequent contact, or a rarely used term leaves CLAUDE.md and remains in the `memory/` directory alone. A term or person that comes up often, or belongs to active work, moves into CLAUDE.md. The memory-management skill of Anthropic's productivity plugin, in the anthropics/knowledge-work-plugins repository, names these moves demotion and promotion.